**Q: Brand.ai just went with Claude without comparing it to anything else, didn't it?**

It did compare. Anthropic's case study on brand.ai, a brand management company, says brand.ai evaluated multiple AI models before choosing Claude, and that the deciding factor was Claude's ability to understand and preserve authentic brand voice. Co-founder Michael Carter described what he saw: "From our first tests with Claude, we were struck by its thoughtful and nuanced communication." He added, "There was a distinctly human quality to its responses that set it apart from other models." These are Carter's impressions from brand.ai's own testing, and the case study doesn't name the Claude model version or the other models that were evaluated.